The Hostinger Connector plugin for Claude Code offers one-prompt deployments to Hostinger, meaning a single request to Claude is enough to deploy. The supported kinds are static sites, Node.js apps (which are built on Hostinger), full WordPress site imports, and WordPress plugins and themes. On the Agency Plan, static and PHP sites can be deployed the same way.